Claude Cowork stuck for Anthropic sales leader Travis Bryant because of its interface, by his own account. He gives three reasons. Prompts read like English sentences. Outputs land in formats he already works in, namely docs, web pages and Salesforce updates. The human-in-the-loop pattern is also built in, meaning that Claude proposes and he approves before anything ships.